A web agency uses the Browser pane in the Claude Code desktop app to preview sites under development. Two team leads want different limits. Amara is happy for developers to open outside pages there but doesn't want Claude acting on them. Jun wants the pane used for local previews and nothing else.

Each wish maps to its own Claude Code setting. Amara's is `browserExternalPageTools`, which keeps Claude's tools off external pages in the desktop Browser pane. Jun's is `disableBrowserExternalNavigation`, which limits the pane to localhost for people and for Claude alike.

The difference is who gets restricted: the first key targets Claude's tools, while the second also confines the humans using the pane. Both work only in managed settings, so neither lead can commit them to `.claude/settings.json`. The administrator who deploys the organization's settings has to apply whichever one the agency picks.